Claude Opus 4.6, Claude Opus 4.5, Claude Opus 3, Claude Sonnet 4.6, Claude Sonnet 4.5, and Claude Haiku 4.5 support text watermarking, the imperceptible mark embedded in generated text, but with a condition. When temperature, top_p, or top_k is set to a non-default value, outputs from these six models may not reliably carry the watermark, so the text may have no detectable Claude mark.